`allowed_hosts` in a Claude Managed Agents (beta) environment grants access by host, not by operation. Once a host is allowed, the sandbox can send it uploads such as `git push` and package publishing. The sandbox can also use any credential that a command supplies, including one that someone hid in text the agent reads. As a result, a prompt injection could use any host the sandbox can reach to copy files out.